An engineer at a print shop maintains a Python script that turns customer PDFs into preview pictures. The script uses PyMuPDF, and he has been asked to find another library that can do the same job quickly.

Anthropic's PDF skill reference, the file `skills/pdf/REFERENCE.md` in the anthropics/skills repository, points to pypdfium2. This library is a Python binding for PDFium, which is Chromium's PDF library, and it is listed under an Apache/BSD license. The reference describes pypdfium2 as excellent for fast PDF rendering and image generation and says that it serves as a PyMuPDF replacement, which matches the engineer's task.

Getting started takes an import and one call to open a file:

```python
import pypdfium2 as pdfium

pdf = pdfium.PdfDocument("document.pdf")
```

From the loaded document he can render pages to images or extract their text.